`error.details.error_code` is the location in the response body where the Enable API Key endpoint puts its specific error codes, such as `org_api_key_limit_exceeded` or `sandbox_egress_restricted`. The endpoint, `POST /v1/organizations/api_keys/{api_key_id}/enable` in the Claude API's beta organization API, turns a disabled key back on. Besides those specific codes, it can return the general Claude API HTTP errors, as any method can.